**Update the `ant` CLI before the next `ant apply`**

Anyone who uses `ant apply` with Claude Managed Agents should first update the `ant` CLI if the installed copy predates the December 9, 2026 change to custom tools. The reason lies in the API responses. Custom tools can now carry a permission policy, which governs whether their calls are allowed, and a custom tool with no policy set is reported in responses as `always_allow`.